An MCP tool that takes six minutes to respond won't finish within the default limit of a self-hosted Claude Managed Agents server, because the server gives up an MCP tool call after `4m`. Allowing longer calls means raising `limits.mcp_call_timeout` (`CMA_LIMITS__MCP_CALL_TIMEOUT`) in the YAML settings file and restarting the servers. With Docker Compose, the file is `compose.config.yaml`, and these commands run from its directory. The second one should show `healthy`, since the restart succeeds even if the server can't start.

```bash
docker compose restart cma-server
docker compose ps cma-server
```